**Q: What's on the agenda for Anthropic's Compliance API webinar?**

Three topics make up "Securing & Governing Claude: The Compliance API and Security Integrations". The first is Compliance API essentials, meaning what the Claude Compliance API exposes and how Primary Owners turn it on. That API gives Primary Owners programmatic access to their organization's usage data. Second comes fitting Claude into an existing security stack: how conversation content and activity events reach the tools a team already runs, across Claude Enterprise and Claude Platform. The last topic looks ahead to future evolutions of the Compliance API, which Anthropic describes as what it is building toward to deepen programmatic access to usage data.